The MCP connector in the Claude API is stricter about server names on Claude Sonnet 5.6 than on Claude Sonnet 5.5. Some names that the older model accepts now return a 400 error. `localhost:8080` is one, and its colon is the reason. Short names built from ASCII letters, digits, hyphens, and underscores need no change. Test any other name, and rename the server if the API rejects it.